**Design note: conventions for tool classes in the Anthropic Java SDK**

Our tools are Java classes registered through the class-based `addTool()` on the beta `MessageCreateParams` builder. The SDK derives each tool's name and parameter schema from the class, so class design decides what Claude sees.

*Descriptions.* Every tool class carries `@JsonClassDescription`, and every public parameter field carries `@JsonPropertyDescription`. Both come from the Jackson package `com.fasterxml.jackson.annotation`.

*Types and logic.* A parameter with fixed choices can be an enum, such as `public Unit unit` where `Unit` has `CELSIUS` and `FAHRENHEIT`. The tool's work can sit in the class itself, in a method like `execute()` that returns a simple object, for instance a `Weather` with a public `temperature` field.

*Names.* Check the generated name before relying on it. A capital gains a leading underscore after a lowercase letter, which turns `ParseJSON` into `parse_json`. It also gains one when it sits between a capital and a lowercase letter, which turns `MyJSONParser` into `my_json_parser`. Other positions get none, so the digit in `S3Upload` leads to `s3upload`. When a different name is wanted, `@JsonTypeName` on the class sets it, and the value is used verbatim.

*Schema limits.* By default `addTool()` validates the derived schema locally and raises `IllegalArgumentException` on disallowed content, including `Map` fields and `minimum`. This check resembles the JSON Schema subset that the Claude API supports but differs from it; `default` and `pattern` are among the things it rejects. For a tool that should be checked by the API alone, register it this way, importing the flag from `com.anthropic.core`:

```java
.addTool(GetWeather.class, JsonSchemaLocalValidation.NO)
```